Last week Rafael uploaded a Claude skill for his nonprofit's grant-writing team. One colleague says that it never kicks in when she needs it, and another says that it shows up during unrelated chats. He had assumed the work ended at upload.

The quick checklist in Anthropic's Complete Guide to Building Skills for Claude continues with an "After upload" stage. It says to test the skill in real conversations, monitor for under-triggering and over-triggering, collect user feedback, iterate on the description and instructions, and update the version in the metadata.

His colleagues are describing both failure directions: under-triggering, where the skill activates too rarely, and over-triggering, where it activates too often. Rafael gathers their examples, revises the description and instructions, and raises the version value in the YAML frontmatter of SKILL.md, which currently reads:

```yaml
metadata:
  version: 1.0.0
```